# Blocking and degrading in the root-cause-capa skill

In the claude-for-manufacturing plugin (GitHub repository anthropics/claude-plugins-official), the skill `root-cause-capa` takes as input a nonconformance report, or NCR, written by the skill `ncr-writeup`. The NCR contract between the two skills says what the consumer does when the record is incomplete. It has two kinds of response: blocking, where work stops, and degrading, where work continues in a reduced form.

A missing requirement always blocks. The field `requirement_cited` names the dimension, spec, standard clause or customer requirement that was violated. When it is null and `requirement_not_locatable` is true, `root-cause-capa` stops and points back to `ncr-writeup`, on the ground that nonconformance is always against a requirement. When it is null and the flag is false, the skill also stops, this time because the producer did not follow its own rule.

Approval produces a partial block. If `approval_state` holds anything other than `approved`, nothing customer-facing goes ahead, although the investigation may proceed as a draft.

Gaps in the evidence degrade instead. A finding with `is_subjective` set to true, such as "surface looks wrong", causes the skill to skip the computed pattern checks that need a measured characteristic and to say why it skipped them. An empty `measurements` list leaves it reasoning from the condition as described, with no SPC (statistical process control) drift check possible. Without a `lot_number`, lot-clustering analysis cannot run, and as a result a supplier-caused determination cannot be reached on lot evidence.